Shop by Razorpay, Razorpay's shopping listing on the Claude marketplace, includes three offer tools and four tools for checkout and orders. The offer tools are `get_offers`, `apply_offer` and `remove_offer`. The checkout and order tools are `get_address`, `create_checkout`, `complete_checkout` and `get_order_status`. These seven are among the 14 tools the listing provides, alongside its product-discovery and cart tools.